Watching a sandboxed desktop, and interacting with it by hand, remains possible even when that desktop is isolated for security. The approach is to place the environment in a Docker container and map ports for viewing and interaction. Anthropic takes this approach in its complete working example for Claude's computer use tool, the reference implementation found at https://github.com/anthropics/claude-quickstarts/tree/main/computer-use-demo, in the `computer-use-demo` directory of that repository.